Current events, real-time data, and external systems have something in common: none of them is accessible to a model that can draw only on its training data. That describes Claude's default condition when an application has given it no tools. Until tool use is set up, meaning a way for Claude to ask for outside information and get it back, training data is all that Claude knows.